Gradient Labs charges for its Claude-powered customer support platform through an outcome-based pricing model, which includes tiered pricing for more complex resolutions. Anthropic's case study says this model aligns the company's incentives with its customers' goal of reaching higher automation rates. The case study also described the pricing as profitable and as enabling teams to automate complex resolutions.